**Our MCP server sends progress updates during long jobs, so Claude Desktop on 3P shouldn't time it out, right?**

Progress messages do not extend the limit. To allow longer calls, set `toolTimeoutSec` on the server's `managedMcpServers` entry. It is the maximum number of seconds Claude waits for one tool call to that server, and for those calls it takes the place of `mcpToolTimeoutSec`. Left empty, the MCP tool call timeout applies.

```json
"toolTimeoutSec": 900
```

The value must be a whole number from 5 to 3600; anything else is ignored. Time a user spends on a sign-in or consent step during the call also counts, so give a server that asks for sign-in a generous value.